Citations that point back to real files and messages are what separate trustworthy output from text that sounds plausible but was assembled from nothing. Anthropic's product guide draws that contrast when it lists what users get in practice, and it claims the cited, polished kind of output for Claude Cowork, the version of Claude that runs multi-step tasks on a user's behalf.